# How long Claude Code stays signed in on a remote machine

Claude Desktop's SSH sessions run Claude Code on another machine, and that copy of Claude Code needs a sign-in. For people who use Desktop with a Claude account, two different sign-ins can be involved.

The first is a sign-in that Desktop creates for the remote machine. It lasts up to 30 days, or the organization's session length when that is shorter. The second is the separate sign-in of Desktop's Code tab, on which an SSH session can also run. That one lasts up to 30 days regardless of the organization's session length.

Administrators can't tell which case applies to a given person. The remote-machine sign-in isn't available to every plan and organization, and no list shows which members have it. The working assumption is therefore that each sign-in can last up to 30 days. There is also no setting that disables only the Claude Code sign-in for remote machines.

The organization's session length is set with **Shortened session length**, found under **Security** in **Organization settings > Organization and access** at claude.ai. It caps new sign-ins, so one that already exists may run its full length until the member is signed out. The Code tab's sign-in isn't shortened by it.

Members can end their own sign-ins by logging out at claude.ai under **Settings > Account**. Desktop's entries there carry the name **Claude desktop app**.

The sign-in's credential is kept on the remote machine. Anyone who administers that machine, or who shares the user's login on it, can read the credential, which is why each person should have their own account there.